# Handover Checklist: When the Person Behind Your Plugin Automation Leaves

A Claude Enterprise organization automates plugin management with the Plugins API, and the person who set it up is departing. Work through these items before their last day.

**1. Expect the credential to survive.** The Plugins API authenticates with an Enterprise Admin API key. A key belongs to the organization, and it keeps working after the person who created it has gone. Search your repositories to confirm it was never checked into source control, and confirm that nobody passed it around.

**2. Know who can issue another key.** The organization's primary owner creates these keys in claude.ai on the API settings page, shown as **API** under **Organization settings** (https://claude.ai/admin-settings/api-access).

**3. Record the scopes each job depends on.** A key carries `read:plugins`, `write:plugins`, or both. A nightly listing job uses `GET` endpoints, which accept `read:plugins`. A publishing pipeline uses `POST` or `DELETE`, which accept `write:plugins`. Some endpoints accept additional scopes, and two other scopes also allow reads, so a job that reads successfully does not necessarily hold `read:plugins`.

**4. Take a fresh inventory.** Call `GET /v1/organizations/plugins` instead of relying on the pipeline's own records. Members and administrators can add plugins directly in claude.ai, which means the list may contain entries that no pipeline ever uploaded.

**5. See who received the person's own plugins.** For a plugin that a member owns, `GET /v1/organizations/plugins/{plugin_id}/shares` reports who the member shared it with. Plan to use this as information only: the shares resource is read-only, and it has no endpoint for adding or removing a share.